When an organization deletes inactive sessions in Claude Desktop's third-party mode but wants certain people left out, the way to exempt them is to give them the longest period allowed, 3650 days. The value goes into those people's configuration, and it is set for all three periods: the one for chats, the one for tasks and the one for Code sessions. The keys are `chatSessionRetentionDays`, `taskSessionRetentionDays` and `codeSessionRetentionDays`.